**Q: What is the gotchas file in the ad-manager skill for?**

It is a list of failure modes that waste a business owner's ad budget. The file is `small-business/skills/ad-manager/reference/gotchas.md` in the GitHub repository `anthropics/knowledge-work-plugins`, and it belongs to the ad-manager skill, one of the skills in Anthropic's Small Business plugin. Each entry names a mistake, explains why it matters, and most pair a "bad" response with a "good" one. The mistakes include approving percentages without dollar amounts, bundling changes, quoting a single ROI figure and inventing ad claims. The file says that every one of these has a dollar figure attached in the real world, and gives that as the reason the skill gates execution so tightly.